`DISABLE_DOCTOR_COMMAND` is a Claude Code environment variable that, when set to `1`, hides the `/doctor` setup checkup skill along with its `/checkup` alias. It is useful for managed deployments where users shouldn't run setup diagnostics from a session. The variable doesn't affect the `claude doctor` terminal command, which still runs.

```bash
export DISABLE_DOCTOR_COMMAND=1
claude
```